Collecting the finished artifact from a Claude Managed Agents (beta) session that ran an outcome (a rubric-graded goal) starts with waiting for the session to go idle. The client then goes through the Files API, just as it would for any other session output, and scopes the listing to that session. The scoping is written `scope_id=session.id`, and `files.list` must carry the header `managed-agents-2026-04-01` for that argument to work.